Most Claude API calls from a wedding-planning app go through, yet a call to the Models endpoints is refused. Looking at the outgoing traffic, the developer sees two credentials on each request: the app's API key and one planner's OAuth access token from Linked billing, the Claude Platform OAuth beta feature that bills a linked customer.

Some clients do send both, and the successful calls are the bigger problem. The key takes precedence, so the Claude API authenticates with it and the request isn't restricted to that planner. The Models endpoints are the exception: there, a request carrying both can be refused. For direct HTTP requests, the correct form is the customer's token as a bearer token in the `Authorization` header, with no `x-api-key` header. `ANTHROPIC_API_KEY` should also be unset in that process.